To keep stored chats tidy, a hotel concierge app strips everything except visible text from Claude's replies before sending the history back. The app reaches its reservations system through the MCP connector (beta), which connects the Messages API to remote Model Context Protocol servers, and some of the stripped content should stay.

Under the `mcp-client-2026-09-15` or `mcp-client-2026-11-21` beta header, a reply can start with an `mcp_tool_listing` block, the record of the tools a server returned. Continuing the conversation takes two things. Send the assistant message back unchanged, listing block included, and keep sending the same beta header as before. The API then works from the recorded list and skips asking the server again, so edits on the reservations server don't change what Claude receives in that conversation. The concierge app should store whole assistant messages and filter only for display.